Worried that Claude Code sessions could fetch cloud credentials, Oluwaseun considered cutting his runner machines off from the cloud metadata server entirely.

For self-hosted runners behind the self-hosted Agent Proxy (public beta), the block should be narrower. It targets the account or pod that sessions use, not the whole machine.

On a VM, the runner egress rule already does this. That outbound network rule limits the runner's user to the proxy's address and port. It refuses metadata addresses for that user over both IPv4 and IPv6, while other accounts on the VM keep their access. For runners in Kubernetes, Oluwaseun uses his cloud's control instead.

He also plans for a side effect: once the block is in place, credentials served from the metadata server stop reaching sessions.